**Q: If a Claude model works with one version of an Anthropic tool, is it safe to assume it works with all of them? I'd also like a startup check in code instead of a hardcoded list.**

That assumption isn't safe. On the Claude API, model support varies with the tool and also with the tool's version. The text editor shows this well: `text_editor_20250728` is for Claude 4 and later models, and `text_editor_20250124` is for earlier ones.

For the startup check, use the Models API, which lets your code find out whether a model accepts web search or code execution. For any other Anthropic-provided tool, and for version-level detail, look up the supported models on that tool's own documentation page.